**The GitHub MCP server in Claude Managed Agents**

The GitHub MCP server gives an agent in Claude Managed Agents (beta) the ability to create branches, commit changes and push them, and it is the connection used for making pull requests. An agent declares the server in `mcp_servers` with the URL `https://api.githubcopilot.com/mcp/` and adds an `mcp_toolset` entry to `tools` whose `mcp_server_name` matches the server's name. The agent definition holds that URL but no authentication token.